**Q: I assumed we'd need a server upgrade every time a new Claude model lands on Bedrock. Is that how self-hosted Claude Managed Agents works?**

Not with the default settings on the `bedrock` provider. The server reads Amazon Bedrock's lists of Claude models, and with those lists, agents can use a model that came out after your server's release.

The switch is `inference.list_models`, with the environment variable `CMA_INFERENCE__LIST_MODELS`. It defaults to `true`, so the behavior is on unless someone disabled it. Setting it to `false` stops the server from reading the lists. It is a `bedrock`-only setting and doesn't apply to the `anthropic`, `vertex`, `foundry`, or `gateway` providers.